To let developers use Claude Code without handing each of them the organization's provider key, keep that key on a server and give developers a different secret. An LLM gateway makes this possible. The gateway holds the provider key and authenticates forwarded requests with it, while developers hold only gateway credentials. Credentials are one of the areas that a gateway lets an organization manage centrally, for an Anthropic API upstream and a cloud provider upstream alike.